**One design for hidden credentials, allowlists and audit logs**

An operator of Claude Code or Agent SDK agents may want several things at once: credentials kept in a single secure location instead of copied to every agent, agents that never see those credentials, requests limited to permitted endpoints, and a log of every request for auditing. All four are available when a proxy outside the agent's security boundary adds credentials to the agent's requests and forwards them. That design is the proxy pattern for credential management.